A 65% cut in time spent on manual writing tasks, 60% fewer follow-up clarifications, and 2 weeks to take a new AI-powered tool from idea to production: these are the benefits, given as estimated time savings in audits, attributed to Claude at one large US accounting firm. They come from Anthropic's customer case study of Armanino, which runs Claude on Amazon Bedrock.